**Receiving tokens from `claude -p` as they are produced**

A script that runs Claude Code non-interactively with `claude -p` may want to show the reply as it forms instead of waiting for the finished text. The way to get tokens in real time is a set of three flags: `--output-format stream-json`, `--verbose` and `--include-partial-messages`. The program then reads the output line by line, parsing each line as a separate JSON event object.

```bash
claude -p "Explain recursion" --output-format stream-json --verbose --include-partial-messages
```